A flag saying a supplier caused a defect can exist without anyone having approved it. In Anthropic's Claude for Manufacturing plugin such a flag triggers no action; it is surfaced as a finding still in need of an owner. The instruction for `supplier-quote-request`, the last skill in the `supplier-escape-to-alternate-source` chain, is therefore to check the gate instead of inferring approval from the flag being present. The flag holds that status itself, in its own `approval_state`.